**`{"role": "assistant", "content": response.content}` in a Claude agentic loop**

`{"role": "assistant", "content": response.content}` is the history entry that stores Claude's entire previous reply. In a Python agentic loop on the Claude API, it is appended to `messages` before any tool output is added. The output comes next, in a `"role": "user"` message whose `content` is a list of `tool_result` blocks.

```python
messages.append({"role": "assistant", "content": response.content})
messages.append({
    "role": "user",
    "content": [{
        "type": "tool_result",
        "tool_use_id": tool_use.id,
        "content": json.dumps(result),
    }],
})
```